**Turning a Python function into something an LLM can call**

*I've got an async function that fetches weather alerts and I'd love for Claude to be able to call it through an MCP server. Do I have to hand-write a JSON definition for it?*

No. With the Python MCP SDK (2.4.0 or higher in the weather server tutorial), you decorate the async function with `@mcp.tool(...)`, where `mcp` is your `MCPServer` instance. That makes it a tool, a function the LLM can call. `MCPServer` generates the definition from type hints and the docstring. You can optionally pass a `title` and `annotations`, which are hints for hosts and not guarantees:

```python
mcp = MCPServer("weather", version="1.0.0", subscriptions=False)

WEATHER_TOOL_ANNOTATIONS = ToolAnnotations(
    read_only_hint=True,
    destructive_hint=False,
    idempotent_hint=True,
    open_world_hint=True,
)

@mcp.tool(title="Get Weather Alerts", annotations=WEATHER_TOOL_ANNOTATIONS)
async def get_alerts(state: str):
    """Get weather alerts for a US state."""
    ...
```